**Q: What lands on our team's plate the moment we hit save on an Enterprise Frontier Safeguards workspace?**

Reviewing Safety Cases. On Claude Models on Google Cloud (Anthropic managed), saving or creating a workspace with Enterprise Frontier Safeguards (EFS, in beta) and your bucket makes the Claude Console turn Anthropic Human Review off for that workspace. It's always off with EFS.

Once the change takes effect, the small, specialized team at Anthropic that does this review no longer looks at the workspace's new prompts and responses. From then on, your own reviewers handle Safety Cases. You have 7 days to respond to one, counted from when Anthropic sends it, so monitor your bucket for new arrivals.